**Does every edit to the MCP spec need a formal proposal?**

Only changes to the protocol itself do. Those go through a Specification Enhancement Proposal (SEP), the Model Context Protocol (MCP) project's process for protocol changes. A SEP needs a sponsor, and the sponsor is either a working group or the Core Maintainers.

Bug fixes and clarifications need no SEP. If you have spotted a typo, a broken link or a small specification bug and are not a member of the `modelcontextprotocol` GitHub organization, opening an issue with the "Report a bug" form in the specification repository and describing the fix is sufficient.